Every Monday a greenhouse operator wants sensor readings charted and dropped into a Word report. The developer's prototype agent begins each job by installing half a dozen packages, and he wonders whether that step can go.

It can in a Claude Managed Agents (beta) cloud sandbox, the isolated Linux container that Anthropic manages. The data libraries NumPy, pandas and Matplotlib come pre-installed, as do the document libraries openpyxl, python-docx, python-pptx and pypdf. The agent can summarize readings with pandas, plot them with Matplotlib and write the report with python-docx right away.

One condition applies: these libraries are installed only for the default `python3` interpreter, which is Python 3.11. Python 3.10, 3.12 and 3.13 are present in the sandbox, but without those libraries pre-installed. The developer should tell the agent to run the report script with `python3`, not a command such as `python3.12`.